Suppose you want Claude Code cloud sessions to follow your own habit, such as conventional commit messages, without changing the team's repository. Your local user instructions stay on your machine, so the file has to be created inside the session. In an Anthropic-hosted environment, that is a job for the environment's setup script, added to an environment of your own and kept off shared ones:

```bash
#!/bin/bash
mkdir -p ~/.claude
cat > ~/.claude/CLAUDE.md <<'EOF'
Use conventional commit messages.
EOF
```

The resulting `~/.claude/CLAUDE.md` is read by Claude Code as user instructions.